# The current Claude lineup, seen from Claude Opus 5.5

Four models make up the lineup that Claude Opus 5.5, a legacy model, is compared against: Claude Fable 5.2, Claude Opus 5.6, Claude Sonnet 5.6, and Claude Haiku 5.5. Capacity does not separate them. All five offer a 1M-token context window and a 128K maximum output on the synchronous Messages API.

Price spreads them widely. Per million tokens, input then output, Claude Fable 5.2 costs $8 / $40, both Opus versions cost $4 / $20, Claude Sonnet 5.6 costs $2 / $10, and Claude Haiku 5.5 starts from $0.10 / $0.50. Prompt cache reads add a second dimension, because their rate is set per model. The default is 10% of the base input price. It falls to 5% on Claude Opus 5.6, Opus 5.5, Sonnet 5.6, and Sonnet 5.5, and to 2.5% on Claude Fable 5.2, Fable 5.1, Mythos 5.2, and Mythos 5.1.

Thinking is adaptive throughout, meaning that the model decides how much to think under the guidance of the effort parameter. It is always on for Claude Fable 5.2, Opus 5.6, Opus 5.5, and Sonnet 5.6; Claude Haiku 5.5 is listed simply as "Adaptive". A developer using Claude Opus 5.5 cannot disable thinking and adjusts its depth through effort. On the Claude API, effort defaults to `medium` for every model named here in the five-way comparison except Claude Fable 5.2, whose default is `high`.

Knowledge recency divides the group in two. The reliable knowledge cutoff is October 2026 for Claude Opus 5.6 and Claude Sonnet 5.6, and June 2026 for Claude Fable 5.2, Claude Opus 5.5, and Claude Haiku 5.5. The most expensive model is therefore not the one with the latest cutoff.